# Questions and consent in the `/pre-meeting` skill

Claude for Financial Advisors is an Anthropic plugin of workflows for Claude Cowork, published as a reference implementation that is not actively maintained. Its `/pre-meeting` skill builds a prep document for a client review meeting from the systems an advisor's firm has connected. The skill's instructions separate three kinds of exchange with the advisor: questions, agreements and reports.

**Questions.** Claude is told never to ask permission to gather data. Any question that comes before the document is written must ask for a fact that only the advisor holds.

**Agreements.** Nothing is saved unless the advisor agrees, and the skill seeks agreement on exactly two things. One is saving a portfolio to the analytics platform, which the skill numbers as data source 8 and whose risk and stress-test analytics run only on a saved portfolio. The other is running a report on a report-only portfolio system, under data source 2.

The save request has its own rules. Claude is to ask plainly, once per conversation, ahead of the first save. If a data question remains open at that point, the request travels in the same message. Should the advisor not agree, the document is still written, only without the analytics.

**Reports.** In the close of its chat reply, Claude is instructed to name in plain English anything it created or renamed in a connected system, usually the saved portfolio. Each write gets one short line giving what the item is called and where it lives, since the plugin has no tool that deletes it. This list is a report of what happened, not a second request for approval.